# Briefing: packages and Zod schemas in the mcp-builder SDK v2 example

**Subject.** The example MCP server for TypeScript SDK v2 in the mcp-builder skill of Anthropic's anthropics/skills repository.

**Where each name comes from.** `McpServer` and `createMcpHandler` are imported from `@modelcontextprotocol/server`, and `serveStdio` from `@modelcontextprotocol/server/stdio`. The HTTP helpers sit in separate packages: `@modelcontextprotocol/express` exports `createMcpExpressApp`, and `@modelcontextprotocol/node` exports `toNodeHandler`. Zod, the schema library, is loaded with `import * as z from "zod/v4"`.

**One schema, several jobs.** A single definition describes a user and also yields the TypeScript type:

```typescript
const UserSchema = z.object({
  id: z.string(),
  name: z.string(),
  email: z.string(),
  team: z.string().optional(),
  active: z.boolean()
});

type User = z.infer<typeof UserSchema>;
```

Upstream responses are typed as `unknown` until a schema has checked them. Parsing with `UserSchema.parse(raw)`, or `UserPageSchema.parse(raw)` for a page of search results, validates the data and strips fields that fall outside the schema.

**The schema as an output contract.** The `example_get_user` tool registers `outputSchema: UserSchema`. Its handler escapes the ID with `encodeURIComponent` before placing it in the path, then delivers the parsed user in two forms:

```typescript
async ({ user_id }, ctx) => {
  const raw = await apiRequest<unknown>(`users/${encodeURIComponent(user_id)}`, {}, ctx.mcpReq.signal);
  const user = UserSchema.parse(raw);
  return {
    content: [{ type: "text", text: JSON.stringify(user, null, 2) }],
    structuredContent: user
  };
}
```

Here `apiRequest` is the server's shared upstream client.

**Annotations.** This tool and its companion `example_search_users` are both marked `readOnlyHint: true`, `destructiveHint: false`, `idempotentHint: true` and `openWorldHint: true`.